Connector tools in Claude can run without approval in some places, scheduled tasks among them, even in an organization where members are unable to pick "Always allow" for a tool. Whether members have that choice is shown in the Compliance API's effective organization settings by `connector_tools_default_always_allow`. Not every organization has an admin switch for this setting. Anyone checking Cowork or cloud sessions should read `cowork_mcp_always_allow_enabled` as well.